**Protecting open calls when changing a Docker Compose MCP tunnel**

Calls still open on a Docker Compose Claude Enterprise MCP tunnel can be cut if the proxy is restarted by itself. The safer order halts the tunnel client first and then creates both containers anew in one step. From the install's deployment directory, that order is a single chained command built around `--force-recreate`:

```bash
docker compose stop tunnel-client && docker compose up -d --force-recreate mcp-proxy tunnel-client && sleep 5 && docker compose logs mcp-proxy
```